Three client campaigns, a documentation system, and a task board have left marketing consultant Adaeze with a long list of outside services attached to Claude. She can no longer tell at a glance which connection belongs to which job.

Each item on that list is a Custom Connector, the link between Claude and a remote MCP server, which is an internet-hosted server offering tools, prompts, and resources. Claude allows several of these connections at once, and the recommended practice for keeping things clear is to organize connectors by purpose or by project. Adaeze can see her currently configured connectors by opening Settings and clicking "Connectors" in the sidebar. Working from that list, she decides which connectors serve each client project and which serve a general purpose such as documentation. Grouping them along those lines tells her which server to draw on in a given conversation.